**Q: We're on Claude Enterprise. I've seen `roles = ["admin"]` used with the `anthropic_organization_users` Terraform data source, so I assume the same role names apply to every organization?**

They don't. In the Anthropic Terraform provider (public beta), the values that the `roles` filter of `anthropic_organization_users` accepts depend on the organization type.

Console and API organizations accept `user`, `developer`, `billing`, `admin` and `claude_code_user`. Claude Enterprise organizations accept `user`, `owner`, `primary_owner`, `membership_admin` and `managed`. Only `user` appears in both sets, and `admin` is not among the Claude Enterprise values.

For your organization, pick from the Claude Enterprise set. This example returns users with either owner role:

```hcl
data "anthropic_organization_users" "owners" {
  roles = ["owner", "primary_owner"]
}
```